Some Claude Code slash commands require specific tool access. With nothing set, a command inherits its tool access from the conversation. An author can state the usable tools in the YAML frontmatter at the top of the command's Markdown file, as either a string or an array, for instance `allowed-tools: Read, Grep, Bash(git:*)`. The field for this purpose, documented in the command-development skill of Anthropic's plugin-dev plugin, is `allowed-tools`.